A single Claude turn can end up making more web search calls than its `max_uses` setting suggests. With `max_uses` at 5, for instance, the turn's total may pass five if it was continued using a resumption token, because the limit then applies per request. Ordinarily `max_uses` bounds the whole turn. The per-request counting comes with resumption tokens, part of Resumable Messages, which is in beta on the Claude API.